**Questions and Answers on Surveying an RPG Maker Project with Living World Kit Lite**

*What is Living World Kit Lite for RPG Maker?*
It is a plugin from oasis-b that appears in the Claude marketplace on claude.com. Its listing says that with it Claude finds the bugs in an RPG Maker MV or MZ project and shows how to fix them.

*What does it cost, and what access does the listing claim?*
The listing's own words are "Free and read only."

*Which command shows the layout of the whole game?*
That is the job of `/world-map`, one of the plugin's slash commands. According to the listing, it produces a diagram containing every map of the RPG Maker game along with the way those maps connect to one another.

*Can it examine the plugins that a project uses?*
Yes. The `/plugin-audit` command goes through the plugin list of the RPG Maker project and checks it for two kinds of trouble, namely order problems and conflicts. The same command gives a summary of what each plugin does. The plugins in question are those of the RPG Maker project.

*How might the two commands serve someone who is new to a project?*
A developer picking up an unfamiliar MV or MZ game could run `/world-map` to see all the maps and their connections in one diagram. Running `/plugin-audit` would then tell the developer what each listed plugin does and whether the list has conflicts or problems with its order.